"The lathe made good parts three days ago, so why is it still flagged?" A production supervisor asks this after reading the morning Operations page from the morning-plant-pulse skill of Claude for Manufacturing, Anthropic's plugin for plant work.

The answer depends on which record is open. The skill's compute engine, `pulse_compute.py`, keeps a `down` line that names machines that are down or under repair. An open stop in the newest export holds a machine there until it reports good output 7 or more days later. An open repair order in the newest export holds it until it reports good output two or more days later, or for 30 days if the machine has no output rows. If the lathe's record is an open stop, good parts three days later do not clear it. An open repair order alone would already have released it.